A freelance copywriter adds a footwear brand to his competitor library and watches the terminal sit still for several seconds. He wonders whether something has hung. He is running `quickdesign spy add` from the QuickDesign CLI (`@quickdesign/cli`), which registers a brand in the Spy Brands competitor ad library.

A wait of about 10 seconds is expected. The time goes to one step, `fetchEnrichAndSaveBrandAds()`, which QuickDesign's backend (the BFF) runs inline, inside the same call, after it inserts the brand row. That function fetches the brand's ads through the Meta API, with Playwright as a fallback. It enriches the ads with creative previews and then upserts them, meaning it inserts or updates the stored records. Because this scrape happens before the response is returned, the command does not finish until it is done.